Every week, a café owner has to refresh the music he plays for himself while baking before opening time. He heard a track he liked and wants to know more about the singer and the album, find playlists around what is popular now, and get ideas close to his usual favorites. The Melon plugin for Claude, found in the Claude marketplace, covers all three needs. It lets users browse detailed information about artists, albums and tracks. It supports searching for songs and playlists using Melon charts and trending keywords. It also gives personalized recommendations, which are based on the songs a user loves and listens to most. He adds it through the "Add to Claude" link on its marketplace page, and he will use it in Korean, since the listing says that is currently the only language available.